**Who receives the Anthropic SDK's spans?**

With no extra configuration, the recipient is the OpenTelemetry tracer provider that the application registered, for instance with `trace.set_tracer_provider(provider)` in Python. A tracer provider creates spans and passes them to an exporter. To pick a particular one for the Anthropic SDK's spans, set the `tracer_provider` option. C# expresses the choice as `AddSource("com.anthropic.sdk.csharp*")`. The other spellings are `OpenTelemetry::tracer_provider()` for Rust, `option.WithTracerProvider()` for Go and `tracerProvider` for TypeScript, Java and PHP.